# Code review: a refactoring agent on Claude Opus 4.8

The submitted Messages API request body for an agent that edits code through tools and subagents:

```json
{
  "model": "claude-opus-4-8",
  "max_tokens": 4096,
  "messages": [{"role": "user", "content": "Split the billing module into smaller packages"}]
}
```

**Comment 1: no effort value.** Effort controls how many tokens Claude spends on a response. With nothing set, Claude Opus 4.8 runs at the API default, `high`. For coding and agentic use, both Claude Opus 4.8 and Claude Opus 4.7 should begin at `xhigh`, and that only happens if you request it. Whatever you pass takes precedence over the default.

**Comment 2: the output limit is too small for that level.** At `xhigh` or `max`, Claude Opus 4.8 needs a large `max_tokens` to think and act across subagents and tool calls. Begin at 64k tokens and tune. The same starting figure applies to Claude Opus 5.

```json
{
  "model": "claude-opus-4-8",
  "max_tokens": 64000,
  "output_config": {"effort": "xhigh"},
  "messages": [{"role": "user", "content": "Split the billing module into smaller packages"}]
}
```

**Author:** Why not `max`, since refactors are risky?

**Reviewer:** The Claude Opus 4.7 guidance, which carries over to Claude Opus 4.8, reserves `max` for cases where evals show measurable headroom at `xhigh`. We have no such result.

**Author:** And if the bill is too high?

**Reviewer:** That guidance puts cost-sensitive workloads at `medium` and treats `high` as the minimum for most intelligence-sensitive ones. On Claude Opus 4.8, go to `medium` or `low` only once our evals confirm that the lower level holds quality.